`runner.AllStreaming(ctx)` is the method for iterating over the Anthropic Go SDK's beta streaming tool runner, the helper from `client.Beta.Messages.NewToolRunnerStreaming` that builds Claude's messages and runs their tool calls. Ranging over it yields `events, err` pairs. Each `events` value is ranged over in turn, yielding `event, err` pairs, and `err` is checked at both levels.

```go
for events, err := range runner.AllStreaming(ctx) {
    if err != nil { log.Fatal(err) }
    for event, err := range events {
        if err != nil { log.Fatal(err) }
        fmt.Print(event.Delta.Text)
    }
}
```